**Caching the fixed part of a replacement system prompt in Claude Code**

A custom prompt that replaces Claude Code's default often has two parts: instructions that never vary between runs and context that is new each time. You can give the unchanging part a cache breakpoint of its own. Write the fixed instructions first, the per-run context last, and separate them with a line whose only content is `__SYSTEM_PROMPT_DYNAMIC_BOUNDARY__`. The breakpoint covers what sits above that line. The minimum version is Claude Code v2.1.275, though certain setups require v2.1.334 or later.